**I put `https://example.com/app` in my connector's allowed links. That limits it to `/app` and covers my subdomains too, right?**

Wrong on both counts. Allowed link URIs are the destinations you declare in a Claude Connectors Directory submission so that Claude skips the **Open external link** prompt when your connector uses `ui/open-link`. For an HTTPS origin entry, only the scheme and hostname are matched. Paths, ports, and query strings are ignored, so `/app` narrows nothing, and the entry should simply be `https://example.com`.

Subdomains aren't implied by the parent domain. Give each one its own entry:

```
https://example.com
https://app.example.com
https://docs.example.com
```

A link to a subdomain you left off still works, but the user is asked to confirm it first.